**Are the defaults for compaction and tool-result clearing fine for production on the Claude API, or should I be tuning them?**

Treat the default behavior as a starting point. Compaction (summarizing the conversation) and tool-result clearing (dropping old tool results) have configuration knobs, including trigger thresholds, custom instructions and which tools to exclude. The right production settings depend on what your agent actually does and on its specific context-growth pattern.

This Python example shows thresholds and an exclusion. The numbers are demonstration values, not recommendations:

```python
betas = ["context-management-2025-06-27", "compact-2026-01-12"]
context_management = {
    "edits": [
        {
            "type": "clear_tool_uses_20250919",
            "trigger": {"type": "input_tokens", "value": 200_000},
            "exclude_tools": ["memory"],
        },
        {
            "type": "compact_20260112",
            "trigger": {"type": "input_tokens", "value": 180_000},
        },
    ],
}
```